**Spec for a daily reconciliation job**

*Scope: organization webhooks (beta, Claude API), Python SDK.*

The job exists because Anthropic stays silent when it drops a webhook event, disables an endpoint, or skips an event for a disabled one. It runs once a day. Operators also trigger it by hand when event types are first added to an endpoint, after a receiver outage, and after re-enabling an endpoint.

**Step 1: endpoint state.** Every run begins by confirming that `state` is `enabled`. The client reads an Admin API key from `ANTHROPIC_API_KEY`.

```python
import anthropic

client = anthropic.Anthropic()

for endpoint in client.beta.organization.webhooks.list():
    if endpoint.state != "enabled":
        print(f"Check {endpoint.id}: {endpoint.url} ({endpoint.state})")
```

An organization with no endpoints gets `{"data": [], "has_more": false}` from the API, and the loop prints nothing.

**Step 2: the resources behind each event group in use.**

| Group | Check | Reading the result |
| --- | --- | --- |
| User profiles (Anthropic doesn't send these events) | List profiles by enforcement status | A profile missing from the lists has no open action |
| Customer-managed encryption keys | List the keys and validate each | If no event arrived for the key, `success` ends the check unless Messages API requests fail |
| Customer-owned storage | List buckets and inspect each one covered by Anthropic's daily check | See below |

**Bucket rules.** When `status.healthy` is `false`, the job alerts an operator, who responds as for a storage event, starting by telling the Anthropic account team. When `status.last_checked_at` is more than 2 days old, the account team must also be told.